**Skeleton for a mixed search result call in Python**

*Shortest Anthropic Python SDK example with one preloaded result and one from a tool, please.*

The Claude Messages API request needs three turns: a user turn with a search result and the question, an assistant turn with the tool call, and a user turn with the tool's result. All four param types come from `anthropic.types`. Both results enable citations, since mixed settings cause an error.

```python
from anthropic.types import (
    SearchResultBlockParam, TextBlockParam,
    ToolResultBlockParam, ToolUseBlockParam,
)

client = Anthropic()

knowledge_base_tool = {
    "name": "search_knowledge_base",
    "description": "Search the company knowledge base for information",
    "input_schema": {
        "type": "object",
        "properties": {"query": {"type": "string", "description": "The search query"}},
        "required": ["query"],
    },
}

def result(source, title, text):
    return SearchResultBlockParam(
        type="search_result", source=source, title=title,
        content=[TextBlockParam(type="text", text=text)],
        citations={"enabled": True},
    )

response = client.messages.create(
    model="claude-opus-5-6",
    max_tokens=1024,
    tools=[knowledge_base_tool],
    messages=[
        {"role": "user", "content": [
            result("https://docs.company.com/overview", "Product Overview",
                   "Acme Dashboard is a monitoring tool for distributed systems."),
            TextBlockParam(type="text", text="What is Acme Dashboard, and what does it cost?"),
        ]},
        {"role": "assistant", "content": [
            ToolUseBlockParam(type="tool_use", id="toolu_01A09q90qw90lq917835lq9",
                              name="search_knowledge_base",
                              input={"query": "Acme Dashboard pricing plans"}),
        ]},
        {"role": "user", "content": [
            ToolResultBlockParam(
                type="tool_result", tool_use_id="toolu_01A09q90qw90lq917835lq9",
                content=[result("https://docs.company.com/pricing", "Pricing Plans",
                                "The Starter plan is $10 per user per month.")]),
        ]},
    ],
)
```